**Worked example: the messages behind one conversation in Simple Chat App**

Simple Chat App, the Claude Agent SDK demo in anthropics/claude-agent-sdk-demos, carries conversations over a WebSocket. Suppose a user starts a chat and asks the agent a question.

A new chat comes from the REST API, where `POST /api/chats` creates it and `GET /api/chats` lists all chats. The live exchange uses the socket at `ws://localhost:3001/ws`, and the server confirms that the connection is established with:

```
{ type: "connected" }
```

The client has two kinds of message available. It subscribes to the chat with the first and sends the user's question with the second:

```
{ type: "subscribe", chatId: string }
{ type: "chat", chatId: string, content: string }
```

Chat history travels from the server as `{ type: "history", messages: [...] }`. If the agent is using a tool, the server reports it with a message that carries the tool's name and input:

```
{ type: "tool_use", toolName: string, toolInput: {...} }
```

The AI response itself arrives as `{ type: "assistant_message", content: string }`. A separate message, `{ type: "result", success: boolean }`, marks the query as complete, and `{ type: "error", error: string }` signals that an error occurred.

On the REST side, `GET /api/chats/:id/messages` gets the chat's messages, `GET /api/chats/:id` gets its details and `DELETE /api/chats/:id` deletes it.